The week before launch, a university's IT coordinator, Ingrid, collects three questions from department heads. Do staff reactions to Claude's answers get passed on to Anthropic? Can Claude work on the desktop and automate tasks there? Who decides whether it generates visual content?

All three are matters that Claude Enterprise administrators control. User feedback settings configure whether user feedback is shared with Anthropic. Cowork for Enterprise covers enabling and configuring Cowork mode for the organization; Cowork is the desktop agent mode in which Claude creates files, runs code, and automates workflows. Visual and interactive content controls are the admin controls for visual content generation features.

Ingrid can answer each department head by naming the matching control and then setting it as the university decides. Anthropic suggests introducing advanced capabilities gradually so that teams build confidence.